The admin panel of a cycling-route planner lists active agent conversations, and a designer has sketched a dropdown on each row for switching the inference location on the fly. The backend developer has to decide whether that control can be built.

It can't be built for existing conversations. In Claude Managed Agents (beta), the `inference_geo` pin is part of the agent's model configuration, and the model configuration can't change mid-session. Only `tools` and `mcp_servers` are updatable once a session exists.

The pin can be chosen at two moments. One is when the agent is saved. The other is when a session is created, where a `model` override sets or clears the pin for that single session. The dropdown therefore belongs on the agent settings screen or on the "new conversation" form, and not on rows for sessions that have already been created.